Some checks on a Claude-powered wedding speech writer are yes-or-no, such as whether both names appear, while tone gets a score from a judge model that also writes a short reason. The developer has been stuffing score and reason into a single string.

In the `/claude-api build-eval` layout, the `grade` field of a `results.jsonl` row takes one of three forms: a bool, a number, or a `{metric_id: number}` dict. A judge's reasoning has its own optional sibling field, `explanation: {metric_id: str}`, intended for judge rubrics and keyed by metric id.

```json
{"grade": {"names": 1.0, "tone": 0.5}, "explanation": {"tone": "Warm opening, generic ending."}}
```

A bool or number suits an eval with one quality metric. Once more than one is tracked, as here, `grade` must use the dict form.